**When model capabilities in C# gained new thinking types**

The thinking types within model capabilities grew twice in October 2026 in the Anthropic C# SDK. Release 12.54.0 on 2026-10-07 put `disabled` among them, and release 12.58.0 on 2026-10-15 put `between_tools` there. The second value was not new to the SDK at that point, because 12.51.0 had already introduced `between_tools` as a thinking type on 2026-09-28.